An owner who receives a business briefing with no cash figures and no explanation may conclude that the business has no QuickBooks data, and may waste time reconnecting an account that was merely in a transient state. This happens when a silent QuickBooks response is read as "no data" and the Cash section is dropped without notice. Empty results, a sync still in progress and an auth error can each arrive with no hard exception, according to the gotchas file of the business-pulse skill, part of Anthropic's small-business plugin.